**Which parts of Claude Security pass through our AI security server, and which skip it?**

The line falls between hosted scans and user-driven work. Claude Security scans (beta) are hosted scans of your connected repositories. Their model calls aren't governed by Inference hooks, so they aren't sent to the endpoint where your Claude Enterprise organization's server returns allow or deny verdicts. You see the scan results but not the transcripts.

Two related things are governed. One is a session that a user opens to fix a finding. The other is the Claude Security plugin in Claude Code.